The intended audience for Claude Platform user profiles is any organization that makes Claude available, in a product or service, to people beyond its own company. Gateways, routers and resellers belong to that audience as well. A user profile lets Anthropic distinguish one such customer's requests from the others. Requests that make up the organization's own usage need no user profile.